**I'd like spend limit alerts for Claude Platform on AWS to go to "all admins". Where do I pick that, and can I skip recipients for now?**

Neither is possible. Claude Platform on AWS doesn't offer role-based recipients such as all admins, and a spend limit requires at least one email recipient.

On the Claude Console's **Spend limits** page, a recipient added to **Email recipients** under **Organization limit** satisfies the requirement for both kinds of limit, organization and workspace. If you only want a workspace limit, a recipient under **Workspace limits** is sufficient. Add the recipient first, and then set the monthly limit.